**Market definition slides and market sizing slides compared**

Among the common slide types covered by the Content Mapping Reference in the pitch-deck skill of Anthropic's anthropics/financial-services repository are two market slides. One sets the boundaries of a market, and the other puts numbers on it. The requirements below are typical ones; the reference warns that a given template may differ and that its actual structure should always be followed.

| | Market definition | Market sizing / TAM (total addressable market) |
|---|---|---|
| Typical content | Segments included in scope, with examples or key players; segments excluded from scope, with examples; market definition text; scope rationale | Current market size with its year; growth rate as a CAGR (compound annual growth rate) with its period; future projection with its target year; source-by-source breakdown table; consensus/summary figures; key takeaways |
| Formatting principle | The parallel included and excluded sections use matching formatting | A consensus/summary row appears when multiple sources are shown |

The two slides call for different kinds of care. On a market definition slide, verification concerns classification and wording. Every segment needs the appropriate symbol, ✓ for included and × for excluded. Key players must be assigned to the correct segments, and the definition has to match the methodology of the underlying sources.

A market sizing slide is handled figure by figure. Each data point needs a source citation. Because different sources may give different estimates, each estimate gets its own table row, and the consensus is calculated from those individual sources instead of being copied from one of them. The reference's example headers for the table are Source | [Base Year] Size | CAGR | [Target Year] Projection.